The brand-style skill in Anthropic's Small Business plugin presents six delivery options as a multiple choice. Visual artifacts are styled pages viewed in place and are the default. Word docs are DOCX files to download, and Markdown means plain .md files to download. Notion creates pages in the owner's Notion workspace, and Canva creates Canva Docs in their Canva account. "Best for the skill" lets each skill pick what fits its job. The question is skipped if the owner only came to change colors and a preference is already stored.